**When an approved page points somewhere else**

The browser toolset (beta, in Anthropic's Python and TypeScript SDKs) lets Claude operate a browser through a driver you supply. Its URL policy is a function the SDK consults before each `navigate` call, and the URL in that call is all it sees. An approved page can therefore still send the browser to a host the policy would reject: through an image, a script, a redirect, a link Claude clicks, or a form Claude submits. Egress rules on the container are what block those hosts.

A Python driver with request interception can add a second check through a request hook, which the automation library calls before each request. With Playwright, the hook reuses the policy's function:

```python
import re
from urllib.parse import urlsplit

ALLOWED_HOSTS = ("example.com", "iana.org")
SCHEME_PREFIX = re.compile(r"[a-z][a-z0-9+.-]*:", re.IGNORECASE)

def is_allowed(url: str) -> bool:
    # An example, not a production policy.
    if url.lower() == "about:blank":
        return True
    with_scheme = url if SCHEME_PREFIX.match(url) else f"https://{url}"
    try:
        parts = urlsplit(with_scheme.replace("\\", "/"))
    except ValueError:
        return False
    host = parts.hostname or ""
    listed = any(host == name or host.endswith(f".{name}") for name in ALLOWED_HOSTS)
    return parts.scheme in ("http", "https") and listed

class MyBrowser(BetaAbstractBrowserToolset20260801):
    ...

    # Registered with context.route("**/*", self._guard)
    def _guard(self, route):
        if not is_allowed(route.request.url):
            return route.abort("blockedbyclient")
        route.continue_()
```

Three kinds of traffic bypass `_guard`: WebSocket handshakes, service-worker requests, and redirect hops. The driver should block service workers outright and examine the other two with a hook that sees them. Because `is_allowed()` rejects `ws://` and `wss://`, rewrite them as `http://` and `https://` before checking a WebSocket URL.

Both checks together still leave gaps. The policy never learns where a hostname resolves, and interception misses some requests. An egress policy enforced by the container's network covers both gaps. Rules applied from outside the container, however, don't see loopback inside it.